**Normal mode and cram mode compared in the claude-for-legal study-plan skill**

The study-plan skill in the Law Student plugin of Anthropic's claude-for-legal repository counts the weeks from today's date to the exam, and that count selects one of two scheduling modes.

| | Normal mode | Cram mode |
|---|---|---|
| When | Exam is 4 or more weeks away | Exam is less than 4 weeks away |
| Shape | Learning (first ~60% of the time), drilling (next ~30%), review (last ~10%) | High-yield topics ahead of full coverage |
| What gets the hours | Weak subjects, at ~2x the hours of strong ones | The MBE subjects the skill says historically appear most |
| Rhythm | Day by day: subject, method, length, with slack for the student's actual life | MBE blocks daily, essays every other day, one simulated exam a week |

The two modes allocate time on different grounds. Normal mode weights by the individual student's weaknesses. Cram mode applies 80/20 prioritization, giving the largest share to Civ Pro, Evidence, Con Law and Contracts, and only minimum viable coverage to narrower subjects.

Cram mode carries a warning that the skill tells Claude to state openly: "You're less than four weeks out. This is cram mode — the plan prioritizes high-yield topics over full coverage. You will leave gaps. That's the tradeoff at this point."

The end of a cram plan eases off. The skill calls for sleep and a taper over the last 2-3 days, and it forbids scheduling hard drilling the day before the exam. It justifies this with the claim that students who cram through the night before score worse.